While debugging Claude for Word, a support engineer named Tomas sees a console warning about a key in the add-in's address. His team connects the Claude for M365 add-ins to Microsoft Foundry and passes the resource API key after the `?` in the manifest URL.

The warning is about placement. The browser sends the query string (the part after `?`) to the server on every load, where request logs record it. The fragment (the part after `#`) stays in the browser. A manifest that keeps URL configuration must put six keys after `#`, never after `?`: `gateway_token`, `azure_api_key`, `google_client_secret`, `otlp_headers`, `inference_headers`, and `mcp_servers`.

The add-in warns in the console when one of these keys arrives in the query string, and it ignores the key there from October 19, 2026. Tomas moves `azure_api_key` behind `#`, raises the manifest's `<Version>` number, and redeploys.